**I've been reading the Zoom Plugin's Video SDK material for Unity, and my understanding is that token signing belongs on a server, not inside the Unity app. Have I got that right?**

Yes. In the architecture that the Zoom Plugin (a partner-built Claude plugin for Zoom integrations) describes for the Video SDK on Unity, the Session Manager Script, which sits at the center of the design, calls a Token API. That Token API relies on a server-side JWT signer. The flowchart shows the chain in two lines:

```text
SessionMgr --> TokenAPI[Token API]
TokenAPI --> Signer[Server JWT Signer]
```

The plugin's design guidance states the matching rule for the client side: "Avoid direct credential logic in Unity client."